**Claude streamed two paragraphs, then stopped with `stop_reason` of `refusal`. We threw the text away. Do we still pay?**

Yes. On the Claude API, a refusal that stops a response partway through is billed, even though discarding the partial output is the right thing to do. A refusal is what you get when a safety classifier, a check on requests and responses, declines the request. Refusals that arrive before any output aren't always free either: certain refusal categories are billed in that case too, so an empty `content` array doesn't prove there was no charge. Rate limits are a separate matter with a simpler rule. Every refused request counts against your rate limits, whether or not it was billed.